**Our LLM gateway only accepts tokens that expire quickly. Can a self-hosted Claude Managed Agents server handle that?**

Yes. When a self-hosted Claude Managed Agents server uses `inference.provider: gateway` and the gateway wants short-lived tokens, set `inference.credentials.supplier` to `oauth_exchange` in the server's settings file.

Each token takes two steps. The server first calls an HTTP callback, which is a service you build yourself. That callback hands back an assertion, meaning a signed statement that is usually a JSON Web Token (JWT). The server then presents the assertion to your OAuth token endpoint and receives an access token in exchange. That access token is the credential the server sends to your model gateway.